`Enable Claude Tag in Slack` can refer to two different switches for Claude Tag, Claude working in a team's Slack channels. Where the Claude Tag docs use that name for a control at the top of the Claude Tag admin page, they mean the switch labeled `Enable Claude Tag`. They do not mean the switch on the Slack page that is actually named `Enable Claude Tag in Slack`.